Managing canary traffic, watching for problems and automatically turning a feature flag up or down usually make up the opening stage of a rollout on Anthropic's CI team, and Claude does this work. The approach fits because the majority of that team's deployments sit behind feature flags. As Sachin Malhotra reported in August 2026, the job belongs to an agent he built separately in Claude Code, which operates under his permissions and is capable of progressive deployment behind each flag.